Managed Agents on Claude Models on Google Cloud (Anthropic managed) handles self-hosted workers in its own way. You write the worker, and it authenticates with Google Cloud credentials; the environment key is not what it uses. For custom tools, which are tools your code runs, the worker should send each tool's output back as a `user.custom_tool_result` event. Claude Managed Agents is in beta.